**Which browser and protocol does the claude-quickstarts driver use?**

*Found `browser-toolset` in anthropics/claude-quickstarts. Before I dig in: what does it control, how, and in what language?*

That folder of the anthropics/claude-quickstarts GitHub repository holds an example browser driver for the SDK browser toolset, which is a beta class in Anthropic's Python and TypeScript SDKs. A driver is the component that operates the browser on Claude's behalf. This one comes in both Python and TypeScript, and it controls Chromium through the Chrome DevTools Protocol (CDP). One caution matters before you copy from it: the example isn't production code. Read it to see how a driver can be put together, and for a real agent start with a provider's driver or write your own if none fits.